Building a gift-suggestion assistant, Priya has started drafting a file layout and field list for the notes it will keep about each shopper. She wonders whether that design work must come first.

With a memory store in Claude Managed Agents, Claude can choose the filename and structure on its own. A memory store is a persistent container of text files mounted into the agent's environment. In the Claude Cookbook shopping example of April 24, 2026, whose default model is `claude-sonnet-4-6`, the agent was told what the store was for and when to update it. It then created a Markdown file, `/preferences.md`, organized by topic under the headings Sizes, Style, Budget, Materials, Favorite Brands and Other Notes.

The name is typical and not fixed, so Priya can find the actual paths with the Python SDK call `client.beta.memory_stores.memories.list(store.id, view="full")`. Memory stores are in public beta, and the API may change before general availability.